# How to mute a host through the Datadog REST API

These steps follow the endpoint reference in the `datadog-api` skill, part of the datadog plugin in Anthropic's claude-tag-plugins repository. `${DD_API}` is the site's base URL, such as `https://api.datadoghq.com`.

**1. Find the host.** List hosts with `GET /api/v1/hosts`. It takes the params `filter`, `sort_field`, `sort_dir`, `start`, `count`, `from` and `include_muted_hosts_data`. When only the active and up counts matter, call `GET /api/v1/hosts/totals` instead.

**2. Express the end time in seconds.** The mute body's `end` field is a Unix timestamp in seconds, which fits the general pattern for v1 endpoints. Other parts of the API differ: v2 filter objects accept `now`/`now-1h`, ISO-8601 or Unix milliseconds, and the body of `/api/v2/query/timeseries` wants milliseconds. The reference calls confusing these units "the most common silent-wrong-result bug."

**3. Send the mute.** Here the host is named `web-01`, and `1767225600` is midnight UTC on 1 January 2026.

```bash
curl -X POST "${DD_API}/api/v1/host/web-01/mute" \
  -H "DD-API-KEY: ${DD_API_KEY}" \
  -H "DD-APPLICATION-KEY: ${DD_APP_KEY}" \
  -H "Content-Type: application/json" \
  -d '{"end":1767225600,"message":"Planned maintenance"}'
```

**4. Check before retrying.** According to the reference, no Datadog write endpoint is idempotent, meaning a repeated request is not guaranteed to leave things as a single request would. Its examples are events and monitors: posting an event twice yields two events, and creating a monitor twice yields two monitors. If a retry is possible, check for existence first.

**5. Unmute.** Reverse the mute with `POST /api/v1/host/{name}/unmute`, which for this host is `/api/v1/host/web-01/unmute`.